Which Claude plan a person is on decides whether they can link a personal Microsoft account such as Outlook.com, Hotmail, Live, or MSN. Someone on Free, Pro, Max, or Ultra can do it alone, without an admin. For Team and Enterprise plans the choice doesn't appear at all. That choice, as Anthropic's changelog describes it, is the Personal account option of the Microsoft 365 connector.